A portfolio manager is drafting changes for a client account and building a table that shows how far each position has moved from its reference. She knows the platform has warned about one of the funds, and she looks for that warning in the table and in the memo explaining the proposed changes. It appears in neither.

Anthropic's Claude for Financial Advisors plugin keeps it out deliberately. Its fund-health rules concern the health flags a connected platform returns on the funds held and the fund ideas beside them. That content never goes where a figure is measured against a reference, and it never goes into a proposed change. The rules name four places it stays out of: a drift table, a draft plan, a before-and-after comparison and a rationale memo. A flag describes the holdings as they stand and is not a recommendation, and it appears where the running skill puts it.